**My company runs on UKG and I'd love to have UKG Anywhere in Claude. Am I right that buying it goes through our UKG admin?**

Yes. The purchase route given on the Claude marketplace listing for UKG Anywhere is that UKG customer administrators can request purchase. If your company is a UKG customer and you are not one of its UKG administrators, that administrator is the person to talk to. The product being requested is the plugin that brings HR and workforce data into Claude via the UKG MCP server, with skills for the directory, time off and accruals, pay statements, and company documents.